An engraving workshop found two identical brass plaques on the bench for a single order. The logs showed that the assistant had sent Claude the finished result of the first engraving job, and that Claude had called the engraving tool a second time.

The workshop uses async tools on the Claude API, where a slow custom tool call is answered with a running result and its output follows as a late result. In rare cases, Claude calls the same tool again and doesn't use the late result. That matters whenever a second run costs money or changes something, and cutting metal does both.

The protection belongs in the tool's code. When a repeat call names an order that is still being engraved, the tool returns the job that's already running. When the order is done, it returns the stored result. In neither case does it start the machine again.